**The subtitling studio's snippet file**

Editors at a subtitling studio keep a text file of line-length limits, timing conventions, and rules for song lyrics. Before each job with `claude-opus-5-5`, someone copies the file into the conversation, and on busy days someone forgets.

The studio is using prompts for a job that suits Agent Skills. A prompt is a conversation-level instruction, appropriate for a one-off task such as "shorten this one caption." An Agent Skill is a reusable, filesystem-based package of instructions that is created once and loads on demand, so the same guidance doesn't have to be repeated across conversations.

The developer moves the snippet file's contents into a custom Skill, uploads it through the Skills API, and makes it available to the app's requests. Then `claude-opus-5-5` uses the conventions automatically when a request is relevant, and prompts carry only what is specific to that day's film.